# A conversation about tidying up a Claude project

Marcus and Elena share a Claude project called "Vendor review" on their company's Team plan. Elena created it.

**Marcus:** I had a useful chat with Claude about pricing yesterday, but I started it outside the project. Can it be filed there?

**Elena:** Yes. Next to the chat name there's a dropdown arrow. Click it and pick "Add to project." A modal called **Move chat** opens, where you browse or search for "Vendor review" and click it.

**Marcus:** And if I pick the wrong project?

**Elena:** Use that dropdown again inside the chat. It also moves chats between projects and removes them from projects.

**Marcus:** I keep going back to the Projects page to open this one. Is there a shortcut?

**Elena:** Star it. With the project open, click the star icon in the upper right corner. From the "Projects" page, the "..." button on the project has a "Star" option that does the same thing. After that it shows up in your starred items, in the panel you get by hovering over the left side of your account.

**Marcus:** Last thing. Tomas moved to another team. Is he still a member?

**Elena:** The sharing menu will tell us, because it lists all current members with their permission levels. I could select a different role for him there. Since he's done with this work, I'll click his current role and choose "Remove access," which I can do as the project creator.